`showClearContextOnPlanAccept` is a Boolean Claude Code setting that changes the approval menu Claude shows after it finishes a plan in plan mode. Set to `true`, it puts a new first option, **Yes, clear context and …**, at the top of that menu. Picking the option approves the plan, clears the conversation context, and begins implementation from the plan alone. The default is `false`. The key works in any settings file: user (`~/.claude/settings.json`), project (`.claude/settings.json`), local (`.claude/settings.local.json`) or managed.

```json
{
  "showClearContextOnPlanAccept": true
}
```